Reading the compliance tracker, pulling a deadline report, or asking what's due soon needs no special confirmation. Recording a new `last_filed` date for a non-lawyer does: it requires an explicit yes to the question of whether an attorney or qualified registered agent reviewed the filing. Claude learns the user's role from the `## Who's using this` heading in the plugin's CLAUDE.md, checked before directing or confirming any filing. This check is the consequential-action gate in the update mode of the entity-compliance skill, within the corporate-legal plugin of `anthropics/claude-for-legal`.